**How to define an MCP tool that accepts a PDF from Claude**

These steps apply to a remote MCP server that is listed in Claude's Connectors Directory and serves MCP revision 2026-07-28. They use the experimental extension `io.modelcontextprotocol/files`, which can change in breaking ways.

1. Choose a top-level argument of `inputSchema` to be the file argument, the argument that takes the user's file. Give it an object schema and add `x-mcp-file` to that schema.
2. Copy the file object's `properties` and `required` exactly as shown below. With an altered shape, Claude might not recognize the argument, and calls that set it either never arrive at your server or don't declare `upload`.
3. Put your limits in `x-mcp-file` and repeat them in `description`.
4. Because the tool saves a file, set a `title`, `readOnlyHint: false` and `destructiveHint: true` in `annotations`.

```json
{
  "name": "save_to_folder",
  "description": "Save a file to a folder",
  "annotations": { "title": "Save to folder", "readOnlyHint": false, "destructiveHint": true },
  "inputSchema": {
    "type": "object",
    "properties": {
      "folderId": { "type": "string" },
      "file": {
        "type": "object",
        "description": "A PDF of up to 50 MiB.",
        "x-mcp-file": { "accept": ["application/pdf"], "maxSize": 52428800 },
        "properties": {
          "id": { "type": "string", "minLength": 1, "maxLength": 128 },
          "name": { "type": "string" },
          "mimeType": { "type": "string" },
          "size": { "type": "integer", "minimum": 0 },
          "digest": {
            "type": "object",
            "properties": {
              "algorithm": { "const": "sha-256" },
              "value": { "type": "string" }
            },
            "required": ["algorithm", "value"]
          }
        },
        "required": ["id", "mimeType", "size"]
      }
    },
    "required": ["folderId", "file"]
  }
}
```

Here `maxSize` is 52428800, which is 50 MiB. Claude can turn away a larger file before your tool is called, while `accept` serves only as a hint. Your handler therefore needs its own checks of both the size and the type.